**Engagement rate as a check on score movement**

The engagement rate in an eval hill-climb measures how often the mechanism under test fired, for example how often a Claude-powered agent called a tool or wrote to memory. In the `/claude-api hillclimb` loop it helps interpret the score. If the score moved and the engagement rate did not, the movement is probably noise or an artifact of the harness, the code that runs the eval. The next task is to find out which of the two it is, before another change is stacked on top.